**`ant` CLI and SDK workers**

The `ant` CLI includes a prebuilt environment worker for Claude Managed Agents self-hosted sandboxes (beta), and so do three SDKs: Python, TypeScript and Go. An environment worker is the process on your infrastructure that claims queued sessions, runs the tool calls Claude requests and posts the results back. For deployments on a sandbox provider, companies such as Cloudflare, Daytona and Modal publish platform guides of their own.